Subscribing to events from MCP servers is a feature that Anthropic added in Claude Code 2.1.349. It arrived as an opt-in beta, so a user has to choose to take part, and it was offered on the Pro, Max and Ultra plans. The release notes point to https://code.claude.com/docs/en/mcp for details and ask for feedback at https://github.com/anthropics/claude-code/issues.